**`ant` dumped a wall of JSON after a failed storage command. What do I read?**

Q: Hi all, I'm new to this. I ran an `ant` command while setting up customer-owned storage for Enterprise Frontier Safeguards, the API refused it, and a big response came back. Which part matters?

A: Find `error.details.error_code`. When the Admin API refuses a customer-owned storage request for Enterprise Frontier Safeguards (EFS, in beta), the `ant` CLI prints the entire response body, so the code is already in that output. Go to the `error` object, then `details`, then `error_code`. If the failure is a 401 error, get a new access token with the `org:admin` scope, because those tokens are short-lived.